**Q: RTMS or Meeting SDK for a Zoom bot? How do I pick?**

The RTMS bot guide in the partner-built Zoom plugin, in Anthropic's anthropics/knowledge-work-plugins repository, names four situations that favor RTMS (Real-Time Media Streams):

- You only need to observe or transcribe, with no interaction needed.
- You want the bot to operate invisibly.
- You are processing external meetings, with permission.
- You want minimal resource usage.

An RTMS bot is a read-only service that stays out of the participant list. When the bot has to be a visible participant with full meeting control, the guide points to its alternative, a Meeting SDK Bot (Linux).